An administrator at a large manufacturer loops over all the company's Slack workspaces to collect the channels configured for Claude. Most calls succeed, but a few return 404, even though she has checked the identifiers twice and the company does own those workspaces.

The cause may be how they are owned. The beta Claude Tag List Slack Channels endpoint of the Claude API, `GET /v1/organizations/claude_tag/slack_channels`, returns 404 for a workspace that the organization owns only through a Slack Enterprise Grid, until that workspace is set up. For such a workspace, the 404 reflects missing setup and not a mistyped `slack_workspace_id`. Her script can record these workspaces as awaiting setup and continue with the others, and she can query them again once setup is done.